**An old trick of mine is ending the conversation with a half-written assistant message so Claude continues from it. Does that still work on Claude Opus 5.6?**

No. That technique is called prefill, and Claude Opus 5.6 doesn't allow it. A request whose `messages` list (`Messages` in C# and Go) ends with a prefilled assistant turn can return a 400 error, whichever model the code was written for. Remove the trailing assistant turn. This Python request ends on the user's message:

```python
client.messages.create(
    model="claude-opus-5-6",
    max_tokens=4096,
    messages=[{"role": "user", "content": "Write a haiku about rain."}],
)
```

The 4096 limit is low, so revisit `max_tokens` when you adapt the example.